A property manager's software team runs an AI agent that handles maintenance requests for a block of flats. Every new session starts blank, so the agent keeps rediscovering that the boiler contractor only answers by phone. The lead developer wants to know whether the agent can hold on to such lessons.

Anthropic announced built-in memory for Claude Managed Agents for this purpose. The feature was released in public beta on the Claude Platform, and it lets agents learn from every session. Memories are stored as files, which developers can export and manage via the API. To try it, the developer would visit the Claude Console or use Anthropic's CLI, a command-line tool, to deploy an agent with memory. The announced release stage was public beta.